A trailing `*` in `subject_prefix` stands in for a pod or container name at the end of an Idira Secure Workload Access SPIFFE ID. A Workload Identity Federation rule for the Claude API would use a value like this:

```
spiffe://prod.example.com/k8s-nodegroup/ns/my-namespace/sa/my-service-account/*
```

Access goes to every workload whose SPIFFE ID begins with the prefix. Leave the `/` in front of the `*`; without it, the rule matches `my-service-account-2` as well.